# Checklist: handling `null` and variant fields when parsing Claude Enterprise plugins

A parser for the Plugins API (Claude Enterprise organizations only) meets plugins from API uploads, from people in claude.ai, and from Git synchronization. Test these cases before shipping.

**Owner variants**
- Handle `{"type": "organization"}` and, for a member's personal marketplace, `{"type": "user", "user_id": "user_..."}`.
- Expect `null` in `organization_installation_preference` and `organization_installation_preference_inherited` on member-owned plugins. On organization-owned ones, the first is the organization-wide value and the second tells whether the marketplace's default supplies it.

**Creator variants**
- Accept `user_actor` in `created_by`, with `user_id` and an `email_address` that might be `null`. It identifies a person in claude.ai.
- Accept `api_actor`, whose `api_key_id` looks like `apikey_...`.
- Add a fallback branch, because further actor types might appear.
- Accept a `null` `created_by`, which means no creator was recorded. Git-synchronized plugins are an example.

**Declared metadata**
- Allow `null` in `display_name`, `description`, and `manifest_version`, which correspond to the declared `displayName`, `description`, and `version`.
- Do not assert equality with `plugin.json`. For a Git plugin, the `marketplace.json` entry sets `name` and may also set those three values.

**Components of the served version (the one members receive)**
- Allow `components` to be `null` when not recorded.
- Parse each item as `type`, `name`, and `description`. Items arrive by type in the sequence `skill`, `mcp_server`, `command`, `agent`, `hook`, `cli`, and by name within each type.
- Label `name` by type: a manifest key for `mcp_server`, an event for `hook`, and an executable for `cli`. None of those three ever carries a `description`.